**Saying which kinds of user prompts a client handles**

Mei's desktop assistant, a Model Context Protocol (MCP) client, has always announced `"elicitation": {}`. She has just added support for sending users to a web page, and she wonders how servers would know.

Elicitation is how an MCP server gathers information from a user. MCP proposal SEP-1036 (created 2025-07-22, status Final) added a `url` mode beside form mode and, as a breaking change, requires clients to specify which elicitation modes they support. Previously, clients declared only `"elicitation": {}` with no mode. Because Mei's client now handles both, it declares:

```json
{
  "capabilities": {
    "elicitation": {
      "form": {},
      "url": {}
    }
  }
}
```

SEP-1036 is preserved as a historical record, so she should check the current MCP specification and its changelog for later changes.